**Decision guide: client assertion or client secret in Claude Platform OAuth**

A confidential client in Claude Platform OAuth (beta) has two ways to authenticate to the pushed authorization request (PAR), token and revocation endpoints on `auth.claude.com`.

**Option 1: a client assertion.** This is a JWT sent under a variation of the RFC 7523 `private_key_jwt` method. It depends on an identity provider, because the provider, and not your app, issues and signs the token. `auth.claude.com` then checks it using the keys registered for that issuer and your app's settings. It fits a back end that already obtains JWTs from such a provider.

One consequence deserves attention before you choose it. Any JWT from the provider that satisfies the app's subject pattern and claim conditions is accepted as your app. If the provider issues tokens to several workloads, tighten those two settings until only the intended back end matches.

**Option 2: a client secret.** Only confidential clients can use it. Put `client_secret` in the request body where `client_assertion_type` and `client_assertion` would otherwise go.

| Method | Body parameters |
| --- | --- |
| Assertion | `client_id`, `client_assertion_type`, `client_assertion` |
| Secret | `client_id`, `client_secret` |

**What doesn't depend on the choice.** Credentials travel in the body, which can be JSON or `application/x-www-form-urlencoded` as long as `Content-Type` agrees. `auth.claude.com` rejects credentials placed in a URL query string. It also doesn't read them from an HTTP Basic `Authorization` header, and the PAR endpoint can refuse a request that includes one. If your OAuth library sends the secret through HTTP Basic, configure it to post the secret in the body.